AWS Agents is a plugin in the Claude plugin marketplace, with its listing at claude.com/marketplace/plugins/aws-agents. The listing sums up its job in one line: "Build, deploy, and operate AI agents on AWS." The plugin is a collection of skills that span an agent's life cycle on AWS. They start at scaffolding an agent with Amazon Bedrock AgentCore and continue through connecting tools, memory, policies, evaluation, debugging and production hardening.